Mei writes a small HTTP wrapper for a tutoring app that checks how large each lesson prompt is before sending it to Claude. The app reaches Claude through Google Cloud (Anthropic managed), the route at `claude.googleapis.com`, and she needs to know which headers her wrapper should attach.

The call she wants is Claude's Token Count API, which returns the number of input tokens in a Message without creating that Message. On this route the request carries three headers:

```bash
-H 'Content-Type: application/json' \
-H 'anthropic-version: 2026-10-21' \
-H "Authorization: Bearer $(gcloud auth application-default print-access-token)"
```

The first marks the body as JSON, and the second names the API version. The third holds a bearer token printed by the `gcloud` command. In a shell, that line uses double quotes so the command inside `$(...)` runs and its output is inserted.